**I'm new to payments and need to add checkout and maybe Venmo to a small web shop. Does the PayPal plugin for Claude come with any real guidance or sample code?**

It does, in a skill named paypal-best-practices. This skill is part of the PayPal plugin listed in the Claude plugin marketplace, and it provides PayPal integration guidance, code examples and best practices.

Both checkout and Venmo are among its listed uses. The uses named in the plugin's marketplace listing also include card fields, BNPL, Pay Later, subscriptions, invoicing, disputes, payouts, webhooks, APMs, JS SDK v5 and JS SDK v6.